**Has Anthropic added any way to get a custom widget on my phone's Home Screen through Claude? I thought I saw something about it in December.**

Yes. On December 14, 2026, the Claude changelog announced that people using the Claude app for iPhone, iPad, and Android could ask Claude for a personal Home Screen widget. The feature launched in beta and was offered on the Pro, Max, and Ultra plans. You don't pick from a fixed menu; you request the widget from Claude in a chat. The illustration that accompanied the announcement showed a blue meeting widget reading "Budget review in 24:56" with a Join option.